Claude Code 2.1.206 gave `/cd` directory path suggestions that match the behavior of `/add-dir`, and it let `/login` support Anthropic-operated public gateway endpoints. The release improved the quality of `/code-review` findings on claude-opus-4-8 across all effort levels. For Amazon Bedrock users, it fixed a multi-minute startup hang that occurred when an `awsCredentialExport` helper was used on networks with restricted egress.